Google, Bing and IndexNow are the three places to which pages can be submitted from Claude using the Hermoso SEO & AI Search plugin, as its Claude marketplace listing states. A site owner trying to get found in search engines would find this function listed alongside the plugin's other tasks, such as auditing pages, researching keywords and writing blog posts.